**Writing an alert message from a Claude Enterprise plugin scan**

An alert about a flagged plugin should state the main concern, and one about an errored scan should state why no assessment came back. The Plugins API puts both explanations in a single field, so check `status` and `assessment` first. Expect `null` when a `warn` or `fail` scan named no concern, and whenever the scan neither warned, failed, nor errored. Concerns outside the listed set, even newer ones, arrive as `other`. Under the `ce-plugins-2026-09-01` beta, hyphens replace underscores in the `warn` and `fail` values. The field is `content_scan.reason`.